`retrieveMetadata(fileId)` on `client.files()` looks up the metadata of a file already uploaded to the Claude Files API. Two sibling methods in the Claude Java SDK take the same `String fileId` argument: `download(fileId)` downloads a file, and `delete(fileId)` removes one. The ID comes from `id()` on the `FileMetadata` that an upload returns. None of the three needs a beta header on SDK 2.56.0 or later.

```java
client.files().retrieveMetadata(fileId);
client.files().download(fileId);
client.files().delete(fileId);
```